**What a low eval score does and does not tell you**

An eval score counts how many test cases a model got right, where each case pairs an input with its expected answer. A low score says too many cases came back wrong. It does not say whether the model or the prompt is to blame. Claude Academy's Introduction to Evals course points to the failed cases themselves as the way to settle that question, because reading them shows what went wrong and why.